`aws-external-anthropic:DisableKey` is the IAM action behind this Claude Platform on AWS route, where `{id}` is the URL-encoded KMS key ARN:

```text
DELETE /v1/organizations/external_keys/{id}
```

A successful call removes the organization's customer-managed encryption key (CMEK) registration for that ARN. The AWS KMS key is not disabled or altered. The request is rejected for as long as any workspace still uses the key, so the permission alone does not guarantee that removal succeeds.